**Q: If my Claude analytics agent picks the right field and queries it properly, the number it returns has to be right, doesn't it?**

Not necessarily. Anthropic's data team points out in its June 2026 article on self-service analytics with Claude that an agent can use the right field in the appropriate way while the data itself is incorrect. A correct query over bad data still returns a bad answer. For that reason the team lists data quality checks among its online validation steps and calls adding basic ones generally good hygiene. The checks it describes ensure three things about the referenced field: that it is up-to-date, that it is complete, and that it has no anomalies.